CLAUDE.md, the guidance file for Claude Code, can live in four locations: managed policy, user, project and local. Managed policy is the org-level file, user holds personal preferences for every project on your machine, project is shared with the team through the repo, and local holds git-ignored notes for a single repository. Claude loads all four together at launch. They stack on top of one another, and none of them is dropped.